**How to approve connectors, desktop extensions and skills for a Claude organization**

These steps apply to Claude Team and Enterprise plans and need the Owner or Primary Owner role. An Admin can invite and remove people but can't change these settings.

1. **Decide a day-one connector list.** A connector links Claude to another system, such as Google Drive, Gmail or a CRM. Agree on the ones staff get at launch, then open Organization settings > Connectors and add only those.

2. **Limit what each connector may do.** Both plans let you restrict a connector's actions for the whole organization.

3. **Decide who may use each connector.** On Team, every connector you add is available to all staff, so a limit such as "only the development team uses this one" can exist only as a rule in your AI use policy. On Enterprise you can enforce the same limit as a setting, because custom roles grant connectors, or individual actions within them, to specific groups.

4. **Turn on the desktop extension allowlist if staff use the Claude Desktop app.** Go to Organization settings > Connectors > Desktop, switch the allowlist on, and then add the extensions you approve. Schedule this for a quiet time. Anything that staff installed beforehand is removed and has to be reinstalled.

5. **Require review before skills are published.** In Organization settings > Plugins & skills, check that Publishing is set to Requires review. With that value, an Owner approves a skill before everyone in the organization gets it.

Once the list is in place, name the connectors and skills that are on in your AI use policy, and tell staff whom to ask before connecting anything else.